Halima, an analyst, opens a fresh notebook to try Anthropic's insurance ticket example and hits one missing-module error after another. She has been adding packages one at a time as each import fails.

One line sets up everything for the Claude Cookbook guide "Classification with Claude" (May 19, 2024), which requires Python 3.11+. In a notebook cell, she runs:

```
%pip install -U anthropic voyageai pandas numpy matplotlib scikit-learn
```

The command installs six packages: `anthropic`, `voyageai`, `pandas`, `numpy`, `matplotlib` and `scikit-learn`. One name differs between places: the guide's package list says sklearn, while the install command uses `scikit-learn`. The `voyageai` package is part of the install even though a VoyageAI API key is optional, since the embeddings come pre-computed. In the guide, the cell begins with `%%capture` on the line above the install command.